# Troubleshooting adaptive thinking in the Claude Messages API

Adaptive thinking lets Claude choose, request by request, whether to reason before answering and how long to spend. These four symptoms have known explanations.

**A response opens with a tool call and contains no thinking.** Check `tool_choice`. If it forces a call, the response begins with that call and Claude does no thinking ahead of it. Forced tool use has a second catch: some Claude models reject it.

**Claude reasons less at turn 40 than it did at turn 2.** Per-request thinking tends to decline as a conversation gets longer. For a hard question that arrives late, steer that turn from the prompt, for example by ending the user message with `Please think hard before responding.`

**Responses consume the entire output limit.** Look at the effort level, the main control over how often and how deeply Claude thinks. At `high` and above, Claude is more likely to spend all of `max_tokens`. Set the limit with room to spare.

**The model answers without thinking unless asked.** Adaptive thinking is the Messages API default, but on some models thinking is off by default. For those, set `thinking` to `{"type": "adaptive"}`. The opposite request, `thinking: {"type": "disabled"}`, switches thinking off only on models that accept that value.

To confirm a fix, inspect `thinking_tokens`, found under `output_tokens_details` in the response's `usage`. Watch the number over a sample of real traffic, since one response without thinking can be normal: no effort level guarantees a thinking block.